**How do I tell `evaluation.py` in mcp-builder how to start my local server and give it an API key?**

Use the three stdio options of `scripts/evaluation.py`, the evaluation script in the mcp-builder skill of Anthropic's anthropics/skills repository. Stdio is the transport for locally run MCP servers, which the script launches automatically. `-c`/`--command` names the command that runs the server, such as `python` or `node`. `-a`/`--args` supplies the arguments for that command, such as `server.py`. `-e`/`--env` sets environment variables in `KEY=VALUE` format, and that is where a key for the server goes:

```bash
python scripts/evaluation.py \
  -t stdio \
  -c python \
  -a my_mcp_server.py \
  -e API_KEY=abc123 \
  -e DEBUG=true \
  evaluation.xml
```